Legacy zero data retention (Legacy ZDR) and HIPAA readiness are the two data handling arrangements that customers of Claude in Microsoft Foundry can request. Legacy ZDR is open to eligible customers, on request and subject to Anthropic's approval. HIPAA readiness is for organizations that handle protected health information (PHI), and Claude in Microsoft Foundry is an eligible service if the organization meets the requirements.